**Q: How many ways are there to integrate Zoom Contact Center on the web?**

Three, according to the `contact-center/web` skill in the partner-built Zoom plugin in Anthropic's knowledge-work-plugins repository. The skill calls them integration modes. The first is a Contact Center App that runs inside the Zoom client and uses the Zoom Apps SDK engagement APIs and events. The second is an external website embed, built with the Campaign SDK and web scripts or with the video client initialization pattern. The third is Smart Embed, which pairs an iframe with a `postMessage` event contract.